**Q: Once I've approved a contact action in the Common Room plugin, what happens next? I assume Claude has to come back to me before starting another run.**

That assumption holds: the contact-actions skill tells Claude never to chain a second run without asking. After the seller approves, the skill has Claude call either `commonroom_enroll_in_sequence` or `commonroom_push_contacts` to start the run. Claude is then to report two things: the runId, which identifies the run and is used later to read its results from the action log, and any contacts that were rejected up front.